**My understanding is that Claude can check capital-account statements before they go out. Is that right, and is it a sample or all of them?**

That's right, and it covers all of them. In Anthropic's guide "The AI investment firm", Claude ties every capital-account statement to the net asset value (NAV) pack and flags mismatches. The timing is specified as well: this happens before distribution. The step belongs to the guide's use case on checking the fund administrator's NAV, which also has code reconciling positions, prices, accruals, and fees, and agents proposing a root cause for each break found in that reconciliation.